Editors at a small magazine use a Claude-powered story-development tool that displays the recap of each long brainstorming chat. One editor dislikes a phrase in a recap and asks for a button to reword it before the chat goes on.

Showing the recap is fine, but an edited version cannot be what goes back to the API. With on-demand compaction (beta on the Claude API, header `compact-2026-09-04`), the summary arrives in a `compaction` block with two parts: `content`, which is text that a person can read, and `signature`. Future requests must carry that block exactly as it was returned, with both fields untouched.

The developer can render `content` read-only and keep the original block in the stored history. If the editor wants Claude to see a correction, it can be written in the next user turn, which follows the block in `messages`.